**Is there a Claude plugin for Instana, and does the "Verified" label on it mean Anthropic built it?**

There is one, but Anthropic did not build it. The Claude marketplace lists a plugin called MCP Instana Server, and its listing names the MCP Instana Team as the maker. The listing describes it as an "MCP Instana Server for Observability" and offers an "Add to Claude" link.

The Verified label is the plugin's developer tier. In the Claude marketplace, Verified plugins come from developers whose identity Anthropic has verified, so for MCP Instana Server the label is a statement about who the developer is, not a claim of Anthropic authorship.